A consultant's client pays for API usage and wants his Claude Code work billed that way. He codes in VS Code and often has to leave his desk in the middle of a task, which he would like to pick up on the train.

Two additions in Claude Code 2.1.79 fit his case. The `--console` flag on `claude auth login` authenticates with the Anthropic Console, which means API billing:

```bash
claude auth login --console
```

In VS Code, the same release added the `/remote-control` command. Running it bridges the session to claude.ai/code, where he can continue it from a browser or a phone.